**Worked example: a DCF valuation model from two Agent Skills**

A finance team wants Claude to build a discounted cash flow (DCF) model in a spreadsheet, following the team's own method. Company-specific analytical procedures are a typical organizational use of Agent Skills, the folders of instructions, scripts and resources that extend Claude through the Claude API. The plan pairs a custom Skill holding the DCF method with Anthropic's pre-built Excel Skill, `xlsx`.

With the Python SDK, the first call uploads the directory and the second uses the ID that comes back:

```python
import anthropic
from anthropic.lib import files_from_dir

client = anthropic.Anthropic()

dcf_skill = client.skills.create(
    files=files_from_dir("/path/to/dcf_skill"),
)
dcf_skill_id = dcf_skill.id

response = client.messages.create(
    model="claude-opus-5-6",
    max_tokens=4096,
    container={
        "skills": [
            {"type": "anthropic", "skill_id": "xlsx", "version": "latest"},
            {"type": "custom", "skill_id": dcf_skill_id, "version": "latest"},
        ]
    },
    messages=[
        {
            "role": "user",
            "content": "Build a DCF valuation model for a SaaS company",
        }
    ],
    tools=[{"type": "code_execution_20250825", "name": "code_execution"}],
)
print(response)
```

Both entries in `container["skills"]` share one shape. They differ in `type` (`anthropic` or `custom`) and in the style of `skill_id`: a short name for the Excel Skill, and the value of `dcf_skill.id` for the uploaded one. The `code_execution_20250825` tool must be present for either kind.

The user message names neither Skill. Here `claude-opus-5-6` picks up listed Skills automatically when they are relevant to the request, and multiple Skills compose, so the valuation procedure and spreadsheet creation can serve the same job. The DCF directory must fit the upload limit of 30 MB, counted across all files and measured uncompressed.